Priya builds internal tools for a logistics firm, and her managers keep asking whether the notes Zoom writes after their calls could show up in the company's own systems. She has never worked with Zoom's APIs and wants one place to start.

Anthropic's GitHub repository `anthropics/knowledge-work-plugins` has a partner-built folder, and inside it is the Zoom plugin, a Claude plugin for planning, building and debugging Zoom integrations. Among its use-case guides is one titled "AI Companion Integration," found at `partner-built/zoom-plugin/skills/general/use-cases/ai-companion-integration.md`. The guide covers integrating with Zoom AI Companion for meeting summaries, transcripts and AI-powered features. That matches what Priya's managers want. It lists which features are reachable by API, which plugin skill fits each job, and gives example code for fetching summaries and transcripts and for receiving webhooks.